A newsroom developer built a status tile for the agent that drafts the morning digest. The tile shows zero activity and no error, although editors received the digest. The tile calls `GET /v1/deployment_runs` in Claude Managed Agents (beta), which lists the runs that deployments have produced, and it passes the optional `deployment_id` query parameter to narrow the list to one deployment.

A mistyped ID would explain the symptom. Filtering by a `deployment_id` that does not exist returns status 200 with empty data, so the call looks successful. To check, the developer omits the parameter, which lists runs across all deployments in the workspace, and compares the `deployment_id` field on those runs with the value in the tile's configuration. The filtered call looks like this:

```bash
curl "https://api.anthropic.com/v1/deployment_runs?deployment_id=$DEPLOYMENT_ID" \
    -H 'anthropic-version: 2026-10-21' \
    -H 'anthropic-beta: managed-agents-2026-04-01' \
    -H "Authorization: Bearer $ANTHROPIC_API_KEY"
```